**Our support bot on the Claude API raises effort just for the hard turns, which keeps our cache intact. Now I'd love to drop thinking too for extra speed. Any catch?**

There may be a compatibility one. What you use today is per-message effort, which changes how much work the model does between user turns while keeping the cached prefix. The settings that turn thinking off, or turn off only up-front thinking, may not combine with it. Check the per-message effort restrictions for the exact setting you want before designing around both. Two more cautions apply: some Claude models reject the thinking-off settings altogether, and either setting can cost quality, so run your eval before shipping.